**Q: I'm new to this. Where does a Claude Code scheduled task get its internet access and environment variables from, given that my laptop is closed?**

They come from the task's cloud environment. Every cloud scheduled task in Claude Code (a saved prompt, repositories and connectors that run automatically, currently in research preview) uses a cloud environment, and that environment controls three things: network access, environment variables, and setup scripts.

The task inherits the environment's network policy on every run. If a run can't reach a host that it needs, the environment's network settings are the place to look.